`mcp_oauth` credentials that include a refresh token are the recommended choice over a long-lived static token when you define a vault credential, an `anthropic_beta_vault_credential`, in the Anthropic Terraform provider (beta). The recommendation has one condition: the service must support OAuth. Whichever kind you use, the API pairs the credential with an agent's MCP server by URL alone.